**A spreadsheet for the auditors without copying from chat**

Bram, a risk analyst, has been copying tables out of a conversation with Claude and pasting them into Excel, fixing broken columns each time. He needs a SOC 2 control matrix, a table that maps each control to the documents that support it, to share with the auditors.

Claude in the desktop app can write files directly to his folder, so the copying is unnecessary. In a Claude Cowork task with access to the audit folder, Bram asks for the matrix as an Excel file:

```
Create a spreadsheet in this folder mapping each SOC 2
control to the documents that support it. Include columns
for control ID, description, evidence documents, and
coverage status.
```

Claude creates the spreadsheet in that folder, and Bram shares the file with the auditors.